**Q: Odd one. After we updated Claude Desktop in mid-November, an internal site that needs a client certificate quit loading in the built-in browser. Our gateway still works fine. What broke?**

That matches a breaking change in Claude Desktop v5.11492.0 (2026-11-12). From that version, the built-in browser and preview panes sent a client certificate only to sites listed in the `builtinBrowserClientCertificateHosts` setting. In a third-party deployment (one that uses your organization's own model provider) with `builtinBrowserEnabled` on, a site that requires a certificate stops loading there until you list it.

Add the site to `builtinBrowserClientCertificateHosts` through machine-wide device management, the only place that can set the key. Your gateway kept working because gateway and connector connections were not affected by the change.